After adding a connector once setup is finished, a user of Anthropic's employment-legal plugin (claude-for-legal repository) can get it recognized by running `/employment-legal:cold-start-interview --check-integrations`. The cold-start-interview skill behind that command sorts integrations with three symbols. A tested, responding connector gets ✓. A connector that is configured but cannot be probed gets ⚪, along with a short pointer to confirm it in the MCP settings. A missing one gets ✗, accompanied by the manual fallback that the affected feature will use and instructions for connecting it.